**Running a complex Agent Skill in its own session**

When an Agent Skill's workflow is complex enough to gain from a dedicated, focused session, it does not have to run in the main conversation. A separate subagent session can take the skill's instructions and carry out the task, after which the main conversation gets back a summary of the work. The instructions go to the subagent and are not injected into the main conversation. This pattern is called subagent delegation. It is advanced and optional, and support is limited to some clients.